# Who a Claude Code rule applies to

Claude Code can enforce a rule in its harness instead of leaving it to the model's judgment. The two usual tools are permission rules (`allow`, `ask` and `deny` lists that govern what Claude may run, read and fetch) and hooks (something of yours, usually a shell command, that runs at fixed points in Claude's loop). The file that holds a rule or hook determines whose sessions it affects, and there are three scopes.

**Personal.** Both `.claude/settings.local.json` and `~/.claude/settings.json` affect you and nobody else. You may already be writing to this scope without opening an editor: choosing **Yes, and don't ask again** on a command's permission prompt makes Claude Code store that rule in `.claude/settings.local.json`.

**Repository.** `.claude/settings.json`, along with any hooks defined in it, is part of the repo. After it is committed, it covers every person who works there, but its parts do not all switch on at the same moment. Deny rules take effect immediately. `allow` rules stay inactive for a given person until that person accepts the trust dialog for the folder. Workspace trust likewise determines when the repo's hooks begin to run on that person's machine.

**Organization.** Managed settings are owned by the organization and are delivered through the admin console, MDM, or a `managed-settings.json` file. A security team's policy goes here.

The same restraint applies at all three levels: enforce few things. Any hook or deny rule will sometimes trigger in a case where it should not have, and each one needs a person to maintain it. A setup that has grown to forty such rules probably consists mostly of preferences, which Claude could have weighed for itself as guidelines in `CLAUDE.md`.